A platform engineer at a logistics firm keeps the company's infrastructure in Terraform. A colleague has already set up a store of credentials that their Claude Managed Agents use during sessions, and she wants her configuration to look up that store.

The Anthropic Terraform provider covers this with the `anthropic_beta_vault` data source. It retrieves a vault, which stores credentials for use by agents during sessions. The provider's only official source address is `anthropics/anthropic`, and `terraform init` installs it from the Terraform Registry. A provider from any other address could read her Anthropic credentials.

```hcl
terraform {
  required_providers {
    anthropic = {
      source = "anthropics/anthropic"
    }
  }
}

variable "vault_id" {
  type = string
}

data "anthropic_beta_vault" "shared" {
  vault_id = var.vault_id
}
```

The provider is in public beta, so breaking changes may later require her to update this configuration.